**LetsFG's three flight picks**

LetsFG ends its flight search by narrowing the results to three options. The plugin, which is listed in the Claude marketplace and books flights and hotels, labels them best overall, most convenient and cheapest, and gives the reason for each one. Its listing phrases the step as handing the user "three picks instead of three hundred".